An attestation on the Security posture page in claude.ai is a person's recorded statement of how the organization stands on a security control. Three things end it. First, someone can clear it or change it. Second, its end date, held in `review_date`, can arrive. Third, on an automatic control (one rated by a check) or an information-only control (one reported but not rated), the setting's current value can change. For an accepted risk on some automatic controls, the attestation also ends when the check passes. Until one of these happens, the attestation stays in effect.